**Tool results as carriers of outside text**

A tool result can hold text that you don't control, such as a ticket, an email or a fetched page. With async tools in Claude Managed Agents (beta), a script can pass that text to the agent, and an attacker who influences it might try to redirect the agent, which is called indirect prompt injection. While a call is open, the agent might also mistake the text for that call's result. Don't rely on the agent's reading of a result to hold back a risky step.